A screenplay-feedback tool on `claude-opus-5` puts a `cache_control` breakpoint, a prompt caching marker, on each scene that a writer submits. When the developer restarts the conversation from its saved settings after the fifth scene, the request fails with a 400 error coded `thread_unsupported_request`:

```text
thread: a maximum of 4 blocks with cache_control may be provided when `thread` is set. Found 5.
```

The tool uses message threads (beta), which keep a conversation on the server, through the SDK helper. A thread started from `thread.params` resends every message exactly as it was given, old breakpoints included. The fix is to remove breakpoints from earlier messages in the params until the total is within the limit of 4.

A fork behaves differently. On the first turn after `thread.fork()`, the helper leaves out the breakpoints of earlier turns, while the newest messages, `system`, `tools`, and top-level `cache_control` go out as given.